# Code Review: Messages from an MCP Tasks Receiver

The submitted server implements the experimental Model Context Protocol tasks feature of the `2025-11-25` specification, as recorded in SEP-1686 (created 2025-10-20, now a historical record). It acts as the receiver, the side that executes tasks, and it supports sessions, uses authentication and checks task IDs for uniqueness.

**Finding 1: missing task association.** The creation notification is sent as follows:

```json
{ "jsonrpc": "2.0", "method": "notifications/tasks/created", "params": {} }
```

Nothing identifies the task. All requests, responses and notifications associated with a task MUST include `modelcontextprotocol.io/related-task` in `_meta`, which ties them to the originating task across the request lifecycle. Corrected:

```json
{
  "jsonrpc": "2.0",
  "method": "notifications/tasks/created",
  "params": {
    "_meta": {
      "modelcontextprotocol.io/related-task": {
        "taskId": "786512e2-9e0d-44bd-8f29-789f320fe840"
      }
    }
  }
}
```

**Finding 2: wrong code for a reused ID.** A duplicate `taskId` currently produces:

```json
{ "jsonrpc": "2.0", "id": 73, "error": { "code": -32603, "message": "error" } }
```

Code `-32603` (Internal error) is the required code for internal errors. Because this receiver validates uniqueness, a `taskId` already used for a different task takes `-32602` (Invalid params). The message also explains nothing, although receivers SHOULD describe the cause. Corrected:

```json
{
  "jsonrpc": "2.0",
  "id": 73,
  "error": {
    "code": -32602,
    "message": "Task ID already exists: 786512e2-9e0d-44bd-8f29-789f320fe840"
  }
}
```

**Finding 3: no scoping.** In testing, a second session fetched the first session's task. Tasks SHOULD be bound to the creating session and to the authentication context, since this server has both, and `tasks/get`, `tasks/list` and `tasks/result` requests from other sessions or auth contexts SHOULD be rejected.